**Q: I keep seeing "Prophecy DataGPT" mentioned alongside Claude. What is it, exactly?**

Prophecy DataGPT is a Claude plugin listed in the Claude marketplace. Prophecy, the company behind it, describes it as "governed data work for business teams, right in Claude." The idea, as Prophecy frames it, is that a business team supplies the context, such as which accounts matter and what "on track" means, while DataGPT supplies the governed data work. The result is meant to be answers that users can check and rerun inside Claude. Prophecy says each answer arrives with the workflow and code that produced it, which is what makes the checking possible.